A block instead of a consent screen is a possible outcome of opening the Claude Console in Claude Models on Google Cloud (Anthropic managed). One reason an administrator might have to allow the app is that the organization restricts Google services. Another is a Google Admin console value set to something other than **Allow users to access any third-party apps**. To inspect that value, go to **Security > Access and data control > API controls > Settings** and look at **Unconfigured third-party apps**.